Members of a Claude Enterprise organization get no suggestions from Claude about connectors to add while the HIPAA configuration is applied to Claude Code (local mode) and Claude Cowork (local mode), because that feature is unavailable there. They also see no suggested skills or plugins at first, but an Owner can change this second behavior. Such suggestions fall outside Anthropic's Business Associate Agreement (BAA), and the control that enables them is the Skills setting.